# Design note: Claude Tag, Enterprise Grid sharing and Google Cloud rules

In a Claude Tag Google Cloud identity connection, a rule can name one agent, which is Claude's identity in one Slack channel, by the subject of its token. The subject is `wimse://identity.anthropic.com/org/<your organization ID>/agent/` followed by the agent's ID. Two behaviors in a Slack Enterprise Grid affect designs that pin rules to that ID.

**The ID can change.** Sharing a channel with another workspace in the Grid can change its agent ID, and so can ending the share. Deleting and recreating a channel produces a new ID as well. After such a change, whatever names the agent has to be updated, in three places: the provider's attribute condition, the IAM grants and the VPC Service Controls rules.

**The ID can cover more than one channel.** After a public channel is shared inside the Grid, its agent ID becomes usable by other sessions, for example those in other public channels shared the same way. A rule pinned to that subject accepts their tokens too, so it no longer isolates the one channel.

**Organization-wide access needn't name agents.** Where a role suits all of your agents, add the optional mapping `attribute.org` = `assertion.tenant` to the provider and grant the role to one principal set, using your project number, pool ID and organization ID:

```text
principalSet://iam.googleapis.com/projects/123456789/locations/global/workloadIdentityPools/claude/attribute.org/<your organization ID>
```

The `tenant` claim holds the organization ID found between `/org/` and `/agent/` in the subject. The condition `attribute.org == "<your organization ID>"` therefore performs the subject prefix check in claim form. That check admits every agent in the organization and is the minimum, while listing exact subjects is the strongest form.